**What Anthropic's Swift package handles**

Anthropic's Swift package for Apple's Foundation Models framework handles streaming, tool calls and structured responses back into the app's SwiftUI view. Announced on June 8, 2026, the package lets Apple developers call Claude through the framework. The developer passes typed outputs from Apple's on-device models into a Claude request, and the package takes care of those three things.